# Questions and answers on verifying a Zoom UI Toolkit deployment

These answers come from `skills/ui-toolkit/RUNBOOK.md`, the UI Toolkit preflight runbook of the partner-built Zoom plugin in anthropics/knowledge-work-plugins.

**Is the runbook a required part of the skill?**
No. It describes itself as an operational convention that is recommended. The agent-skill standard entrypoint is `SKILL.md`, which doubles as a navigation convention for larger skill docs.

**Which quick probes show that the Zoom UI Toolkit is working?**
There are three. The token endpoint returns a JSON token; `joinSession` succeeds and session events fire; and closing the session cleans up the container with no errors.

**Can the endpoints be tested from a terminal?**
Yes, with two commands that are ready to copy and paste. This one targets the token endpoint and should produce valid JSON:

```bash
curl -sS -i "$UI_TOOLKIT_BASE_URL/api/token"
```

This one confirms that the app route is reachable and should produce valid HTML:

```bash
curl -sS -i "$UI_TOOLKIT_BASE_URL"
```

**What extra checks apply when the app is deployed under a basePath or subpath?**
Two things should be verified in such deployments: the API route URLs and the asset paths.

**What should be done when an API answers with HTML where JSON was expected?**
The runbook's instruction is to re-check the route mapping or the proxy.